**One pin fewer for aiohttp users of the Claude Python SDK**

Because `anthropic` 1.x includes its aiohttp transport in the SDK itself, a project using `DefaultAioHttpClient()` has one less third-party package to track. The `aiohttp` extra now brings in `aiohttp` and nothing more, so the dependency file can shrink to the line below. The entry that disappears is `httpx-aiohttp`, on the condition that this client was the only thing it was pinned for.

```
anthropic[aiohttp]>=1,<2
```